**Q: New to this. How does the MCP Inspector CLI know which server to talk to?**

You point it at a Model Context Protocol (MCP) server in one of three ways: a positional command for a stdio server, a `--server-url` for HTTP/SSE, or a named server from a catalog or config file.

```bash
# stdio: everything positional is the command to spawn
mcp-inspector --cli node build/index.js --method tools/list

# HTTP
mcp-inspector --cli https://api.example.com/mcp --transport http --method tools/list

# From a file
mcp-inspector --cli --config ./mcp.json --server myserver --method tools/list
```

In the stdio form the Inspector launches the command itself, here `node build/index.js`. The HTTP example gives the URL together with `--transport http`. In the file form, `--config` locates the file and `--server` picks the entry by name.